A quality engineer reads a print whose position callout refers to reference surfaces B and C, yet the drawing never marks which faces those are. Someone has to assign them, and she wants that assignment visible instead of buried.

The geometry estimate contract of the claude-for-manufacturing plugin (anthropics/claude-plugins-official) separates the two cases. Each datum has a `label` (A, B, C), `feature`, `basis` and `source_ref`. The required `basis` is `stated` when the drawing identifies the datum feature. It is `inferred` when the datum was assigned from the dimension scheme because the drawing references it without identifying its feature.

Every `inferred` datum is shown at Gate 3, where the estimator rules on the estimate. In the contract's worked example, PN-4471-B Rev 2, datum A is identified on the drawing, while B and C are inferred and go to Gate 3.